**Two tickets, both labeled "coding"**

At a dental-practice software company, two requests arrive in the same week. One asks for a helper that patches small reported bugs in the scheduling screen. The other asks for an agent that restructures the whole billing module over several hours without supervision.

Claude Sonnet 5.6 and Claude Opus 5.6 both handle coding and enterprise work, and scope separates them. Sonnet 5.6 pairs speed with capability for well-scoped workloads: bug fixes, targeted code generation, data analysis, content creation, visual understanding and agentic tool use. Opus 5.6 is aimed at complex agentic coding and enterprise work: multihour autonomous coding agents, large-scale refactoring, complex systems engineering, vision-heavy workflows and computer use.

The bug-patching helper therefore starts on Sonnet 5.6, and the billing restructure starts on Opus 5.6 (`claude-opus-5-6`).